**Q: I've never used Elasticsearch. What do I need running before the Claude Cookbook's Contextual BM25 code will work?**

The Contextual BM25 (keyword search) code in the Claude Cookbook contextual retrieval guide (September 13, 2024) needs Elasticsearch running locally. Docker is the easiest way to start it:

```bash
docker run -d --name elasticsearch -p 9200:9200 -p 9300:9300 \
  -e "discovery.type=single-node" \
  -e "xpack.security.enabled=false" \
  elasticsearch:9.2.0
```

Be aware that this is a local setup that turns Elasticsearch security off through `xpack.security.enabled=false`.

To confirm the container is up, run `docker ps | grep elasticsearch`. If port 9200 is in use, run `docker stop elasticsearch && docker rm elasticsearch`. For other issues, read the output of `docker logs elasticsearch`.